A completed device check in the Zoom plugin's probe-sdk example hands back the device list together with both diagnostic results:

```javascript
return { ok: true, devices: devices.devices, audioResult, videoResult };
```

Five steps come before that return, in this order: asking for media permission, listing the devices, choosing camera, microphone and speaker IDs, testing audio, and testing video. The code that carries them out with the Zoom Probe SDK is an async function taking a `videoCanvas` argument, named `runDeviceChecks(videoCanvas)` in the Diagnostic Page Pattern example.